After a university's IT team replaced the access key on its course-catalog service, staff using Claude in Excel began seeing that the server "refused the credentials it was sent (HTTP 401)".

The university runs the Claude for M365 add-ins through Google Cloud Vertex AI, and the catalog is a connector, an MCP server listed in the admin's `mcp_servers` configuration. The error means the add-in connected without a user sign-in and the server answered `401`. The administrator checks that the names and values in the entry's `headers` are still valid on the server, which would expose an outdated key. An entry with no `headers` needs the credential that the server expects added there.

If each user should instead sign in to the server with OAuth, the administrator sets this on the server's entry:

```json
"discover": true
```